**`parent_organization_centralized_management_organization_updated`**

This activity type appears in the Claude Compliance API activity feed, which is read with `GET /v1/compliance/activities`. It is about one organization's position on the Centralized Management setup of its parent organization. The feed records it when that organization's approval of the setup changed, and also when the organization's administrators were reminded to approve. The string field `parent_organization_id` identifies the parent organization running the setup, in a form such as "parent_org_01HX...".